Mythos 5.2 is listed on fewer platforms than any other Claude model that supports the browser and computer use SDK toolsets, the beta Python and TypeScript classes for operating a browser or desktop. Its four platforms are the Claude API, Claude Models on Google Cloud (Anthropic managed), Claude Models on Google Cloud (Google managed) and Microsoft Foundry (hosted on Anthropic). Amazon Bedrock, Claude Platform on AWS and Microsoft Foundry (hosted on Azure) do not list Claude Mythos 5.2.